Mei reviews pull requests for a fitness coaching app. One request raises the version of the meeting library, and she wants to see what changed underneath before she approves it, but she doesn't know where to look first.

The Zoom plugin for Claude has an upgrade checklist for the Zoom Meeting SDK React Native wrapper, written because the wrapper and the native SDKs evolve. Its first three steps compare files between versions:

1. In `src/native/ZoomSDK.ts`, compare the API types.
2. In Android's `RNZoomSDKModule.java`, compare the option mapping.
3. In iOS's `RNZoomSDK.m`, compare the auth/join/start implementations.

Mei puts the old and new copies of each file side by side, in that order. The checklist then continues with smoke tests and a re-validation of the Android and iOS setup requirements.